Files saved, skills not yet available to members: the Claude Enterprise Plugins API has a specific signal for this state. A 503 usually indicates a temporary failure, and an upload that receives one might have been stored, so look at `error.details.error_code` before deciding what happened. The value confirming that storage succeeded but the skills are still out of members' reach is `registration_pending`.